**Claude Cowork on desktop, web and mobile compared**

Claude Cowork, where users hand tasks to Claude, expanded from desktop to web and mobile with Anthropic's update of July 7, 2026. The three surfaces compare as follows.

| | Desktop | Web | Mobile |
|---|---|---|---|
| Way in | Download the Claude desktop app | Home screen at claude.ai | Sidebar of the Claude app for iOS and Android |
| One home for chat and Cowork | Yes | Yes | Announced for web and desktop |

**Desktop.** Anthropic describes desktop as the place for deep work. It offers the full Cowork experience, and on it Claude can also use the user's local files and browser.

**Web and mobile.** These versions open Cowork to people who couldn't install a desktop app.

**The shared home.** On web and desktop, chat and Cowork sit in one place, and a user's projects and artifacts live together across the two.

**Time away from a device.** Work carries on in the background once the laptop is closed, and scheduled tasks run with no device online. In Anthropic's illustration, client prep set for 6 am on a Monday has Claude go through email threads, transcripts and recent news, produce a briefing doc and leave a follow-up email drafted but not sent.

Anthropic refers users to its Help Center for what is available on each surface.